**The `description` field of a Claude Code subagent**

The `description` of a Claude Code subagent is the text Claude uses to decide when to delegate a task to that subagent, a specialized AI assistant with its own context window. It should be clear, since delegation depends on it. It should also be short, because descriptions take up context. This frontmatter line states both what a subagent does and when to use it:

```markdown
description: Scans files and suggests improvements for readability, performance, and best practices. Use after writing or modifying code.
```